Each year a procurement director signs off on a large bill for a commercial database, and he wants to know whether leaving that platform could remove the charge and how long the exit might take. One engagement in Anthropic's Caylent case study bears on both points. For a global enterprise SaaS company, Caylent Accelerate completed a database migration 58% faster, and that company also eliminated $600,000 in annual licensing. Accelerate is Caylent's agentic delivery system, rebuilt on the Claude Agent SDK, which runs hundreds of Claude instances in parallel inside the customer's own AWS account through Amazon Bedrock. The 58% figure is the low end of the range the case study gives for four additional engagements, which ran from 58% to 82% faster. Accelerate can also produce projected savings before a contract is signed.